Grace, a clinical research associate, has an AI flag possible errors in trial documents and wants to separate useful flags from noise. The Claude Academy course AI Fluency for Scientists (beta) shows a real eval, meaning a set of criteria with pass conditions, for such a reviewer. Each flagged error was graded against seven criteria, three of which are:

| Check | Passes when |
|---|---|
| Is the error real? | The document's own text proves it, such as two sections giving different sample sizes. |
| Does it affect the results? | Correcting it would change the rule for declaring success, the stated statistical power, or the width of the confidence intervals. |
| Is it a mistake, not a choice? | It looks like an oversight. It fails if the document explains the choice or a careful author could reasonably have made it on purpose. |